**Obligation Management tools in Ironclad Contracts**

Ironclad Contracts, a plugin in the Claude marketplace, includes a set of Obligation Management tools. With them a user can create, read, list and update contractual obligations tied to Ironclad records. Each obligation is described by its type, name, description, status and owner. Two conditions apply: the tools require Ironclad's Obligations add-on, and access follows the same repository-record permissions as the Ironclad product.